**Could someone paste the full Java snippet for keeping a Claude system prompt cached for an hour? I keep getting lost in the nested builders.**

There are two builders inside one list. The outer one creates the text block, and the inner one creates its cache control, including the TTL (time to live):

```java
import com.anthropic.models.messages.TextBlockParam;
import com.anthropic.models.messages.CacheControlEphemeral;

.systemOfTextBlockParams(List.of(
    TextBlockParam.builder()
        .text(longSystemPrompt)
        .cacheControl(CacheControlEphemeral.builder()
            .ttl(CacheControlEphemeral.Ttl.TTL_1H)
            .build())
        .build()))
```

`TTL_1H` selects one hour. The Claude Java SDK also accepts `TTL_5M` there, and the `.ttl(...)` line is optional altogether. Keep `.systemOfTextBlockParams(...)` as the entry point on the `MessageCreateParams` builder, because `.system(String)` can't carry cache control.